**Anthropic C# SDK 12.24.0**

Version 12.24.0 of the Anthropic C# SDK was released on 2026-05-28 with three API additions. It added support for the model `claude-opus-4-8`, for mid-conversation system blocks (system content placed partway through a conversation), and for the `usage.output_tokens_details` field. C# projects on version 12.23.0, from 2026-05-21, predate all three of these additions.